Priya runs the warehouse software for a furniture distributor. Her staff keep copying stock numbers out of the inventory database and pasting them into an AI chat so the assistant can answer questions about orders. She wants the model to look the numbers up on its own.

The Model Context Protocol (MCP) covers this with tools. Under specification version 2026-07-28, an MCP server can expose tools that a language model invokes to interact with external systems, such as querying a database, calling an API or performing a computation. Priya's team would build a server that offers the inventory lookup as a tool. Every tool is uniquely identified by its name and carries metadata describing its schema. Her lookup therefore needs both: a name that identifies it, and a schema that describes the parameters it expects.